A data engineer named Olga maintains a Python command-line tool that validates pipeline configs. Her team published a matching Claude Code plugin in the official marketplace, and she would like people to hear about it at the moment Claude runs her tool for them.

The `<claude-code-hint />` tag does this: a CLI prints it to stderr, and Claude Code shows the user a one-time prompt to install the named plugin. In Python, the code checks for the `CLAUDECODE` variable and prints to `sys.stderr`:

```python
import os, sys

if os.environ.get("CLAUDECODE"):
    print(
        '<claude-code-hint v="1" type="plugin" value="example-cli@claude-plugins-official" />',
        file=sys.stderr,
    )
```

Olga replaces `example-cli` with the name her plugin has in the official marketplace. The `CLAUDECODE` check works with every Claude Code version, but it also passes in IDE integrated terminals where the extension sets the variable.